# Design Note: Why MCP Events Added Five General Error Codes

SEP-3415, the MCP Events extension proposal (created 2026-10-05, status Final), needed new JSON-RPC errors and had to decide where their numbers come from and how narrow each should be.

**Where the numbers come from.** The MCP core specification divides the JSON-RPC implementation-defined range. The block from `-32000` to `-32019` is left to implementations and is never defined by the specification. The block from `-32020` to `-32099` is handed out sequentially by the specification. The proposal requested the next five codes in the second block. It numbered them `-32023` to `-32027` on the assumption that `-32020` to `-32022` were the only codes allocated at acceptance, and it called the numbers provisional until then. The current specification is the authority on requirements after finalization.

**How broad each code is.** The five are `NotFound`, `Forbidden`, `ResourceExhausted`, `Unsupported` and `CallbackEndpointError`. They are named for reuse across MCP and are not scoped to events. Each puts its specifics in a typed `data` payload, the pattern that `UnsupportedProtocolVersionError.data` uses. A client tells cases apart by code, by method or by a `data` discriminator.

**An illustration.** `ResourceExhausted` (`-32025`) says that a limit or quota imposed by the server was reached. The field `data.limit` names the limit, for example `"subscriptions"`, and `data.max` MAY state the ceiling. A second kind of quota needs only another value in `data.limit` and no new number.

**What this asks of later proposals.** The codes are recorded in the core schema with the others. Future SEPs SHOULD reuse them and not introduce codes that overlap.